Suppose most sessions of an agent in Claude Managed Agents should use global routing, but one session should have its model requests served only from US-based infrastructure. The agent-level choice and the exception live in different places. The usual geography is recorded in the agent's model configuration, and the exception is passed at session creation as a per-session override. In both places the setting is `inference_geo`, the data residency control for where inference runs on supported Claude models.